The RailCore connector, which answers Indian Railways questions in Claude, displays cards in the conversation. Six things appear on these cards: the live train on its route, the station board, trains between stations, a seat calendar, the coach order, and the user's trip. RailCore is listed in the Claude marketplace on claude.com.